A score of 75.6% under a 64,000-token output cap and 68.9% under a 128,000-token cap might suggest that the larger limit hurt. The cap cannot be the cause, because no attempt was truncated in either of those single runs. At 16,384 tokens the same model solved 57.6% of tasks. All three numbers come from Claude Opus 5.5 at its default `medium` effort in Anthropic's repository-task cap measurement.